Between two calls, an associate named Dev finishes work for one client and needs to turn to another. He wonders whether plain words are among the intended ways to reach the tool that keeps his engagements apart.

They are. In the ai-governance-legal plugin of Anthropic's claude-for-legal repository, the matter-workspace skill manages workspaces that each hold one client's or engagement's context. Its description names three occasions for use. The first is working across multiple clients or matters, which is Dev's ordinary day. The second is the user saying "new matter", "switch matter", "list matters" or "close matter". The third is any substantive skill needing to know which matter it is working in. Dev can say "switch matter", or type the command with the matter's short name, called a slug:

```
/ai-governance-legal:matter-workspace switch zenith-renewal
```